The breakdown-diagnosis skill in Anthropic's Claude for Manufacturing plugin draws on photos in Step 4 and the manual in Step 5. From technician photos Claude reads visible damage, leaks, wear, part numbers on the failed component and readings on the machine's own display. It is told to describe what is visible and never to assert a diagnosis from an unclear image. With the manual, Claude matches the fault code and symptom to the manufacturer's troubleshooting tree and cites the page. The skill holds that "A manufacturer's stated tolerance beats an inference."